**Q: How do I run the tests for the `AGENTS.md` plugin in the claude-code repo, and which mode do they exercise?**

That plugin is the agents-md mod, whose folder is `mods/agents-md` in the anthropics/claude-code repository. Its tests run with:

```
claude plugin test mods/agents-md
```

The test file `tests/register.test.ts` covers the default value of the `instructionFiles` option, `claude-md-or-agents-md`. In that mode a project with no instruction files of its own gets its `AGENTS.md` files loaded where and how `CLAUDE.md` would be, while a project with its own `CLAUDE.md` is left to the engine.